**Q: Newest Opus on Azure-hosted Foundry that takes a system message after the first turn?**

Claude Opus 5.5. On Microsoft Foundry (hosted on Azure), three Opus models accept mid-conversation system messages through the Messages API: Claude Opus 5.5, Claude Opus 5 and Claude Opus 4.8. Claude Opus 5.6 isn't one of them.

Three other models complete the six-model list: Claude Sonnet 5.6, Claude Sonnet 5.5 and Claude Haiku 5.5. On any of the six, you can append a `role: "system"` message to `messages` and leave the top-level `system` field alone. If you need Claude Opus 5.6 with this feature on Foundry, it is listed for Microsoft Foundry (hosted on Anthropic).